**Baking game lighting without freezing the level assistant**

An indie studio's level-design assistant bakes lightmaps by running a shell command through the bash tool. Each bake takes minutes, and the designers can't get a reply until it ends.

The Claude API's async tools let an application acknowledge a slow call right away and deliver its result later, on models that support them. Bash doesn't qualify, however. It is an Anthropic-schema client tool, as are the text editor, memory, and computer use tools, and calls to those tools can't be async. The studio should give the agent a custom tool for the slow command:

```json
{
  "name": "bake_lightmaps",
  "description": "Bake the lightmaps of one level. A bake takes minutes.",
  "input_schema": {
    "type": "object",
    "properties": { "level": { "type": "string" } },
    "required": ["level"]
  }
}
```

With the wait tool (`{ "type": "wait_20261101", "name": "wait" }`) also in `tools`, a `bake_lightmaps` call can get a first result with `"status": "running"`.